**When an Entra ID user in many groups gets no role**

People with many group memberships can match none of the `roles` mappings on a self-hosted Claude Managed Agents server, because Microsoft Entra ID leaves the `groups` claim out of their tokens. Two fixes exist. One restricts what Entra ID emits to the groups assigned to the application. The other gives people Entra ID app roles and points the server at them through the provider's `auth.issuers` entry:

```yaml
groups_claim: roles
```